**`*_from_store()` and `*_via_store()` functions in Python**

These Python Claude Agent SDK functions take a `SessionStore`, the adapter that mirrors transcripts to your own backend, as an argument and work on the sessions it holds:

- `list_sessions_from_store()`
- `get_session_info_from_store()`
- `get_session_messages_from_store()`
- `list_subagents_from_store()`
- `get_subagent_messages_from_store()`
- `rename_session_via_store()`
- `tag_session_via_store()`
- `delete_session_via_store()`
- `fork_session_via_store()`

The standalone functions, such as `list_sessions()`, read local session files instead.